**Can I get Claude for Government on my phone? I tried the Claude mobile app and couldn't find where to use my agency account.**

No. Claude for Government isn't available in the Claude mobile apps, so the phone app won't get you there. Members of a Claude for Government deployment use Claude through the Claude apps that their agency makes available, such as Claude Desktop. Which apps you can use depends on what your agency has made available to its members, so check with your agency's administrators if you aren't sure which ones apply to you.